Renaming `agents/summarizer.md` to another file name gives you two agents in the Claude API: `ant apply` treats the new name as a new resource, and the old one stays in place, still tracked by the lockfile `claude-lock.json` although no file declares it. To have the `ant` CLI clear out such leftovers, archiving them or, for skills, deleting them, include `--prune`:

```bash
ant apply --prune .
```